The developer sentiment monitoring agent, built by product manager Jess Yan on Claude Managed Agents, scans a specific list of domains for the latest developer feedback and reports back on common themes. It works with the pre-built web search tool and guidance on focus areas. Because there is so much content to analyze, Yan explains in "Product development in the agentic era," the agent fans research out to multiple agents in parallel, waits for their results and synthesizes the findings.